**Q: I'd love to get positive, negative and neutral numbers for customer reviews from Claude. How should I define the tool?**

Give the tool three required numeric fields. The Claude Cookbook's recipe on extracting structured JSON with tool use (April 3, 2024) defines `print_sentiment_scores` in Python for `claude-haiku-5-5`:

```python
tools = [
    {
        "name": "print_sentiment_scores",
        "description": "Prints the sentiment scores of a given text.",
        "input_schema": {
            "type": "object",
            "properties": {
                "positive_score": {
                    "type": "number",
                    "description": "The positive sentiment score, ranging from 0.0 to 1.0.",
                },
                "negative_score": {
                    "type": "number",
                    "description": "The negative sentiment score, ranging from 0.0 to 1.0.",
                },
                "neutral_score": {
                    "type": "number",
                    "description": "The neutral sentiment score, ranging from 0.0 to 1.0.",
                },
            },
            "required": ["positive_score", "negative_score", "neutral_score"],
        },
    }
]
```

The `input_schema` describes the JSON object you get back. All three properties have type `number` and appear under `required`. The 0.0 to 1.0 range is written in each property's `description` text.